**Returning `None` for missing figures in commerce-agents**

`None`, accompanied by a short note saying why, is what a backend in Anthropic's commerce-agents should return for a figure its platform cannot supply. The backends guide states: "Never return a stand-in zero." In the business snapshot, missing traffic, conversion rate or average order value is `None`, and the note says which. A metric series that cannot be supplied comes back empty with an explanatory note. For a campaign, spend or revenue that the channel does not report is `None`.